A support ticket reaches the team behind a crossword-clue generator: a user got a great clue yesterday, closed the tab, and wants it back. The app saves nothing itself, and a junior developer suggests asking Anthropic for its copy. The company uses the Claude API under legacy zero data retention (Legacy ZDR).

That plan misreads the arrangement. With Legacy ZDR, customer prompts and responses are not stored at rest by Anthropic after the API response has been returned. Exceptions exist where storage is needed to comply with law or to combat misuse. If the team wants a history view, the app should save each response as it arrives.

For what Anthropic still retains under a ZDR agreement, the team can read the zero data retention article at https://privacy.claude.com/en/articles/8956058-i-have-a-zero-data-retention-agreement-with-anthropic-what-products-does-it-apply-to.